**Turning the write tool off, or controlling its approval**

A Managed Agents agent built with the Anthropic Terraform provider can treat its `write` tool differently from its other tools. Availability to Claude is set with the optional Boolean `enabled`, whose value takes precedence over the toolset's `default_config`. Whether each call is auto-approved or needs confirmation is set with the optional `permission_policy`. Both attributes sit under `tools.agent_toolset_20260401.configs.write` in the `anthropic_beta_agent` resource.

```terraform
write = {
  enabled = false
}
```